A Go request with no thinking configuration gets no reasoning from Opus 4.7 or Opus 4.8, yet Claude Opus 5 handles that request with adaptive thinking (Claude choosing dynamically when and how much to think). The Claude API default changed with Claude Opus 5, which has thinking on unless told otherwise. Passing the adaptive union explicitly, through `OfAdaptive` on `anthropic.ThinkingConfigParamUnion`, is equivalent on that model. The Anthropic Go SDK field whose default differs is `Thinking` in `MessageNewParams`.